# Acceptance test plan for a new Inference hooks deployment

Inference hooks let a Claude Enterprise organization route prompts, tool calls and, in beta, uploaded files to its AI security server for an allow or deny verdict. An Owner or Primary owner changes the settings for these tests. Keep induced failures short, since sustained ones trip the circuit breaker and stop enforcement.

**Test A: timeout logging.** With **Enforce verdicts** on and **Mode** at **Allow the request**, delay one verdict past the timeout.
*Expected:* the request proceeds and the Activity Feed gives the reason `endpoint_timeout`. Other problems calling the server show `endpoint_error`, and `internal_error` means the fault was Anthropic's.

**Test B: other modes.** Repeat under **Block the request**, then **Shadow mode**.
*Expected:* no individual entry for the failed request.

**Test C: file records.** While enforcing, have the server deny an upload, then submit one that is refused for its size.
*Expected:* the denial is logged as concerning a file, with no further file data. The size refusal leaves no entry. Files let through without a verdict are logged like requests. Files refused with no verdict are not, nor are files that proceed because Anthropic can't read whether the organization may use Inference hooks.

**Test D: rotation.** Under **Request signing**, click **Rotate secret** (labeled **Generate secret** before any secret exists) and copy the value.
*Expected:* the secret displays once, the old one is irretrievable, and the cutover is immediate with no doubly signed requests. The server copes with stragglers signed by the previous secret.

**Test E: pause.** Turn **Enforce verdicts** off.
*Expected:* traffic to the server ends within about a minute, in-flight requests complete under the old setting, and the settings page stays usable. Checks don't restart unaided, because automatic recovery applies only to trips. Turn the switch back on to finish.